**I'm applying to the Cyber Verification Program on my own, not through an employer. I assumed I could ask for zero data retention on that access. Can I?**

No. When an individual holds a Defense Access grant in Anthropic's Cyber Verification Program (CVP), zero data retention is not available. All traffic under the grant is retained and monitored. This comes from the Monitoring requirement for individuals, and it covers everything sent under the grant rather than a selected part of it. Defense Access is also the only CVP access level for which individuals are eligible, so an individual can't pick a different level to get other terms.